**Multiagent features in Claude Managed Agents are beta**

Running a coordinator agent over a team of subagents in Claude Managed Agents means working with beta functionality. Both the `multiagent` field and the event types that come with it, including `thread_created` and `thread_message_received`, are part of the Managed Agents beta. To opt in from the Python SDK, the Claude Cookbook recipe "Multiagent: coordinate a specialist team," dated May 3, 2026, adds the argument `betas=BETAS` to its `client.beta.agents.create` calls. The list holds a single value, `managed-agents-2026-04-01`:

```python
BETAS = ["managed-agents-2026-04-01"]
```